**Q: Which tools in the Productive connector for Claude deal with resources and reports? Exact names, please.**

Nine of the 17 tools on Productive's Claude marketplace listing fall into those two groups. Seven are resource tools:

- `create_resource`
- `update_resource`
- `delete_resource`
- `describe_resource`
- `load_resource`
- `query_resources`
- `search_resource`

Two are report tools:

- `describe_report`
- `query_report`

Note the spelling: `query_resources` is plural, while the other six resource tools, including `search_resource`, end in the singular `resource`. Both report tools end in the singular `report`. Productive is an agency management platform, and this connector gives Claude access to a user's Productive workspace.